The Claude for Microsoft 365 Install plugin does three setup jobs for the Claude Office add-in. First, it generates the customized add-in manifest. Second, it walks through Azure admin consent. Third, it writes per-user config, and it does this via Microsoft Graph extension attributes. These jobs accompany the plugin's provisioning of direct cloud access through Vertex AI, Bedrock, Azure AI Foundry, or an LLM gateway.